Customer questions pile up in a Slack channel that a software vendor shares with one of its clients. The vendor's support engineer wants Claude to open its own thread under each new question, but every attempt to store that behavior returns `400`.

That behavior is the `thread` reply mode of the Claude Tag API (beta, Claude Enterprise organizations only). Some organizations might not have it, and three kinds of channel never do:

- a channel where Claude hasn't been used, even one that the same request sets up
- a code channel, meaning one started from another channel
- a channel shared with another organization or across workspaces

The client channel is in the third group, so the engineer needs another mode, such as `{"type": "automatic"}` or `{"type": "mention_only"}`. The `always_awake` mode isn't a guaranteed substitute, because it might not be available in a given channel.